Much of the wording that steers the agent at Mei's online bookshop was written a while ago, for an earlier model. She maintains it and cannot tell by reading which lines are stale.

The upkeep step (Step 5) of Anthropic's single-agent-loop-kit gives her a command to run after she has cleared out leftover rules by hand:

```
/claude-api prompt-audit
```

The kit says to run it on three things: the system prompt, the skills and the tool descriptions. The command flags instructions written for older models and proposes a diff, so Mei gets concrete edits to review. The audit is not reserved for whoever looks after the system prompt. Each team that contributes to the agent can also run it on its own skills.